**`prefix_mismatch_behavior` targets one error**

`prefix_mismatch_behavior`, a Claude API setting under `thinking.block_binding` that needs the beta header `thinking-binding-controls-2026-08-01`, addresses the 400 error stating that a thinking block is bound to a different conversation. Several errors resemble it without making that statement, and the setting might not clear them:

- a message that stops after "Invalid `signature` in `thinking` block"
- a message saying "cannot be modified"
- a message concerning `budget_tokens`
- a message concerning `temperature` or a prefilled reply